**Getting a user's feedback on eval inputs**

When a user is asked to review the inputs of an eval built with the `claude-api` skill, their reply comes in chat and names cases by id. The page they read therefore spells out both the question being put to them and that method of replying. No input is skipped or cut short: the complete content of each appears, labelled with its id and tags. This kind of custom HTML page is called an inputs review page.